# Matching capacity to the job in Claude Managed Agents

Three settings let a hosted agent take on more: the model, dynamic workflows and async tools. Each answers a different question about the job.

| Question about the job | If yes | If no |
|---|---|---|
| Is it among the hardest long-horizon work? | `claude-fable-5-2` (Claude Fable 5.2) | `claude-opus-5-6`, the recommended default |
| Does it split across agents or have many pieces? | Enable dynamic workflows, unless cost must stay low | Leave them off |
| Should the agent go on working during tool calls? | Async tools on | They can be turned off |

**Dynamic workflows** are for jobs that use more than one agent. Typical signs are many sources to cross-check, hundreds of documents to review, or the same step repeated over many items. Enabling them takes this agent config entry:

```
multiagent: {type: "multiagent_20261001", workflows: {type: "enabled"}}
```

The system prompt also needs a line naming the kinds of tasks that call for a workflow run. Tokens are used by every agent in a run, which has two consequences: the session needs a budget, and a simple or cost-constrained job is better off without the feature.

**Async tools** change how the agent waits. It continues its work and responds to messages while calls are running, and an approval blocks only the call that requested it. The recommendation is to turn them on, knowing that they can add cost.

Applying one fix to three hundred configuration files points to workflows with a budget on `claude-opus-5-6`. Fixing a single file needs the same model and no workflows.